**The store wins twice, the sandbox wins once**

Three outcomes cover every listed clash between a stored memory and its local file. If both were modified, the stored version replaces the file. If the stored memory was modified and the agent removed the file, the stored version is put back on disk. If the stored memory was removed and the file was modified, the worker recreates the memory from that file. All three are applied at the worker's next sync. These are the conflict rules for memory stores attached with `access: "read_write"` in Claude Managed Agents self-hosted sandboxes (beta).